**Recovering open workflow runs after a dropped stream**

A client that loses its event stream partway through a Claude Managed Agents (beta) session needs to work out which dynamic workflow runs, started by the agent for many-piece work, have not yet ended. Asking the API for a list of runs is not possible, because no such endpoint exists. The state is rebuilt from history: fetch the events that mark each run's start and end, then keep the runs that have a start only. The request that supplies them lists the session's events with two values in `types[]`: `workflow_run.created` and `workflow_run.status_ended`.